While sketching the architecture of a trivia-night question generator, a developer marks the conversation history as "gone when the run ends." A colleague asks whether that is true and whether hosting the sandbox themselves changes it.

For Claude Managed Agents (beta), the label is wrong. Sessions are stateful resources, and a session's transcript persists until you delete it. The feature is not eligible for Zero Data Retention (ZDR). A single exception applies: self-hosted Managed Agents under Legacy ZDR. Self-hosting without Legacy ZDR does not fall under that exception.

If the team wants old transcripts removed, deletion has to be an explicit step in their design. Content that passed through their self-hosted worker, the process that serves sessions, stays in their own environment and is theirs to retain or delete as well.